**I'm new to contributing and not a maintainer of anything. I think one MCP feature should be retired. Am I even allowed to suggest that?**

Yes. Under SEP-2596 (created 2026-04-17), the Model Context Protocol's feature lifecycle and deprecation policy, any contributor may propose a deprecation through the SEP process, the project's route for formal proposals. The same openness covers proposing an extension of a deprecation timeline or the restoration of a feature to Active.

You need a sponsor, and that role belongs to a Maintainer or a Core Maintainer. For a deprecation, at least one criterion has to hold: the feature is superseded by another that covers the same use cases, it carries a security, privacy or interoperability risk that cannot be mitigated in place, or its adoption is negligible relative to its maintenance cost.